Tired of updating a demo by hand, a tooling engineer at Anthropic considers bundling a job with it that would send refreshed files to the public project by itself. The demo is headed for anthropics/claude-code-playground, the GitHub repository of Claude Code setups, skills and demos that the Anthropic DevRel team maintains. The last item of the Pre-flight checklist in its pull request template rules the idea out:

```
- [ ] No automation added that pushes to, or opens PRs against, the public repo
```

Both routes are named. A job that pushes directly to the public repository fails the item, and so does a job that opens pull requests (PRs) against it, so switching from one to the other doesn't help. She removes the job from her pull request and can then tick the box truthfully.